**Recovering recordings in the Zoom Video SDK API**

Getting cloud recordings back in the Zoom Video SDK API is done with a PUT request to a `status` path. For one recording, the request is `PUT /videosdk/sessions/{sessionId}/recordings/{recordingId}/status`, whose operation ID is `recordingStatusUpdateOne`. For a session's recordings together, it is `PUT /videosdk/sessions/{sessionId}/recordings/status`, which the partner-built Zoom plugin's reference lists as `recordingStatusUpdate` with the summary "Recover session's recordings".